The launch-your-agent skill tells Claude how to respond when a founder names a delivery destination for an agent on Claude Managed Agents. Claude names the connector route back: which MCP server, what credential it needs in the vault, and whether it can be wired today or is Next direction #1, the first planned follow-up. Slack and email both take real setup, including app creation, OAuth or a webhook, and a token in a vault. The default is therefore to mock the connector in v0 and wire it for real in v1. If the founder wants it now, Claude pulls the latest connector docs first and then wires it.